**A project subagent is missing its MCP servers in Claude Code**

If a subagent supplied by a repository or an `--add-dir` directory seems to lack the MCP servers it declares for itself, check whether the exact folder has workspace trust. Trust in a parent folder isn't sufficient, and an interactive session in that state won't show a dialog about these servers. Sessions run with `claude -p` or the SDK in a folder you never trusted leave them out as well. The affected configuration is the inline `mcpServers` field in the subagent's frontmatter.